**My test variant is ahead after two days, and I changed both the headline and the offer. Can I call it a winner?**

Not by the testing best practices in the performance-report skill of Anthropic's Marketing plugin. The skill says to test one variable at a time for clean results, and your variant changes two. It also says to define the success metric before launching, to calculate the required sample size before starting, and not to end tests early. On duration, a test should run for a minimum of one full business cycle, which the skill puts at typically one week for B2B. If you sell to businesses, two days is well short of that typical week.